Lift technicians work in basements where their tablet app drops offline. After the signal returns, the app reads the most recent idle event to see what the repair agent needs, and a parts lookup goes unanswered.

In a Claude Managed Agents session with async tools, a call can wait on you while the session is `running`, so the latest idle might not list it. Find such calls in the event history, since a stream sends only new events. Keep a set of handled event IDs so that no call starts twice. In Python, `handle` is your own function:

```python
with client.beta.sessions.events.stream(session.id) as stream:
    history = [e for e in client.beta.sessions.events.list(session.id) if e.processed_at]
    for event in itertools.chain(history, stream):
        if event.id in seen:
            continue
        seen.add(event.id)
        handle(event)
```

`handle` should skip calls that already have a result. An in-memory `seen` survives reconnects but is empty after a restart.